**Q: Our organization enforces an IP allowlist. My understanding is that the Claude API beta only rejects a request when it can see the address is off the list. Have I got that right?**

That is only half of it. The error code `ip_not_in_allowed_range` is returned when the organization's IP allowlist is enforced and the request came either from an address outside the allowlist or from an unknown address. An unknown address gets the same error as one that is known to be outside.

The Claude API beta reference lists this code under HTTP status 403. Its details object is `BetaIPNotInAllowedRangeErrorDetails`, whose `error_code` field is `"ip_not_in_allowed_range"`.